Since morning, Ingrid has kept one Claude Code session open on an embedded firmware project. At five she asks a one-line question after a long meeting, and her plan usage jumps.

Claude reads the full conversation on every request, and each batch of tool results starts another request. A short question in an all-day session therefore still draws usage for the whole conversation. Prompt caching softens this, because Claude Code re-reads that history at the cached token rate.

Her meeting may have added a second cost. After a break longer than the cache lifetime, the next request misses the cache and reprocesses the full context. To keep context small, Ingrid should run `/clear` when switching to unrelated work. In the terminal, `/clear <name>` names the session she is leaving, and `/resume` returns to it.